Preparing for a customer call, analyzing adoption, investigating churn, and enriching a support ticket are tasks that can draw on real-time product data. The Claude marketplace names these four as examples in its listing for the Pendo connector, which links Claude to Pendo for product and user insights. That listing states that the connector supports integrating product data in real time for work of this kind.